**`sessions().resources().list(...)` in Java**

`client.beta().sessions().resources().list(session.id())` returns the resources of a Claude Managed Agents session, such as its mounted GitHub repositories. This beta Java SDK call takes the session ID, and its entries are reached through `.data()`. An entry that represents a GitHub repository is converted with `.asGitHubRepository()`, after which `.id()` yields the resource ID. The example reads the first entry, which here is the repository.

```java
var listed = client.beta().sessions().resources().list(session.id());
var repoResourceId = listed.data().get(0).asGitHubRepository().id();
```